Staff at an architecture firm keep asking whether a request belongs in a chat or in an agent task. Gareth, an Owner of the firm's Claude Enterprise organization, wants that choice gone, and he has been noting admin changes in a spreadsheet so colleagues can follow them.

The setting he needs is Chat and Cowork unified, in Organization settings > Capabilities. It turns on the new unified Claude experience for the organization, where each conversation begins as a chat and continues in a cloud sandbox when code or files are involved. Changes to this setting are recorded in the activity feed, so the spreadsheet is unnecessary for it.

Chat and Cloud code execution and file creation must both be on. The experience isn't yet available to organizations using zero data retention (ZDR), the HIPAA-ready configuration, or customer-managed encryption keys (CMEK).